Some lessons from on-call work come from a tool or environment behaving unexpectedly, with no incident attached. Anthropic's On-Call Kit logs these in one line that states the date, what the surprise was, and what rule follows from it. No heading or table is involved, unlike the incident and investigation formats. The template writes the line as:

```
- GOTCHA ({{date}}): {{the surprise, and the rule it implies — one line}}
```

In the kit's `lessons.md` log this format is called the GOTCHA one-liner.